**Renewal from the new CA covers all installs**

Renewal from the new CA is how a Claude Enterprise MCP tunnel with a server certificate you supplied moves to a different certificate authority (CA). After the new CA has been added to the tunnel, renew the server certificate from it on every install. Check each renewed certificate with the `ca.crt` that belongs to the new CA. An install you skip keeps using the old CA, and its requests fail immediately when an Owner revokes that CA.